The ip-legal `cold-start-interview` skill, the setup interview for the IP plugin in anthropics/claude-for-legal, creates the shared company profile when none exists. In that case ip-legal is the first plugin the user has set up. After the orientation and the fork between quick and full setup, Claude asks the company questions and writes the answers to `~/.claude/plugins/config/claude-for-legal/company-profile.md`, following the template at `references/company-profile-template.md` in the plugin root. It then continues with the plugin-specific questions and tells the user that the other legal plugins will read the saved profile and skip those questions.